False alarms and misses are both possible when Claude Haiku 5.5 reviews agent sessions on a self-hosted Claude Managed Agents server. A session may be flagged in error, and risky behavior may go unnoticed. Some sessions aren't reviewed at all: although new or changed sessions are sent to Claude, very large ones are skipped. These are the limits of a risk detection check.